**Opening images as files and keeping a pending prompt in Claude Code**

Claude can open an image that a user pastes or attaches as a file, with no permission prompt, because of where Claude Code saves it. That improvement shipped on September 17, 2026 in version 2.1.275 and reached Desktop and VS Code as well. A second change in the release dealt with prompts left waiting for an answer. When the container restarted, the existing prompt remained in place and the question was not raised anew, a behavior that applied to hosted sessions.